A senior portfolio analyst is checking a colleague's side-by-side performance figures and suspects that they cover far less time than they appear to. The portfolio-rebalance-review skill in Claude for Financial Advisors warns about exactly this in Step 4b, its comparison of a current portfolio against a proposed one. According to the skill, the platform's performance comparison tool silently narrows to the window that both portfolios cover. Where a recently added holding makes that shared window short, Claude is told to say so and to say how short, because "an eight-month comparison presented as a multi-year one is worse than no comparison at all." Claude reports the periods both books have history for and the difference between them. It quotes what the platform returns rather than recomputing it, and it states the advisory fee that the platform applied.